**We manage Claude Tag's instructions, model and environment through the API and have read-only mode on. Are there any gaps where a person could still edit those three?**

There are two gaps. Read-only mode refuses manual changes to `instructions` or `model`, unless the change is made in Slack on a group direct message. It also refuses manual changes to the environment (`environment_id`), except when someone starts or stops using a self-hosted runner pool.

Because the later change wins, either exception can replace the value that you wrote through the Claude Tag API. Someone changing `model` from Slack in a group direct message succeeds, while the same change on a channel is refused. The Claude Tag API is in beta and limited to Claude Enterprise organizations.